**Reasoning features across clouds**

A company sells a forecasting tool that customers deploy in their own cloud accounts, some on AWS, some on Google Cloud, and some with Microsoft. The developer wants Claude to reason through each forecast before answering and needs to know where that is available.

The feature is thinking, the work that Claude does before it answers. Its status is stable on each of these platforms:

- Claude API
- Amazon Bedrock
- Amazon Bedrock (bedrock-runtime)
- Claude Platform on AWS
- Claude Models on Google Cloud (Anthropic managed)
- Claude Models on Google Cloud (Google managed)
- Microsoft Foundry

All three customer groups therefore have a platform where thinking is stable. Thinking is also eligible for zero data retention (ZDR), with restrictions that apply to Covered Models. Forecasting involves math and analysis, the kind of stepwise work where thinking helps most.